A support ticket reaches a small design-review tool: a customer who registered months ago using their company's Claude account can no longer get in that way. Her account has no password and no other login attached, so her mockups are out of reach.

Apps that offer Sign in with Claude, a beta service that logs users in through `auth.claude.com`, need to plan for this case. Some people in Claude Enterprise organizations can't sign in with Claude, and having signed up that way earlier doesn't exempt them. The remedy is to give every account another way to log in, including accounts that were created through the Claude button. The design tool's developer should attach that second method to all accounts, so that a customer who loses the Claude route still reaches her work.